Calibrated abstention is the math-olympiad skill's practice of admitting failure on a competition problem. When Claude cannot solve the problem, the skill has it say "no confident solution" and report its partial results. The skill, from Anthropic's claude-plugins-official repository, optimizes conditional accuracy, meaning whether a claim of "solved" is right, and it does not optimize coverage.